**The `session.usage` stream event**

`session.usage` is a snapshot that the Claude Managed Agents event stream delivers each time a session settles into idle. It contains the cumulative token counts, the tracked `list_cost` and the configured budget, which shows what a turn cost without a separate `sessions.retrieve` call. In Python (`anthropic>=0.121.0`), for a `session` created with a budget:

```python
with client.beta.sessions.events.stream(
    session.id, betas=["managed-agents-2026-04-01"]
) as stream:
    for ev in stream:
        if ev.type == "session.usage":
            print(ev.usage.list_cost.amount, ev.budget.max_list_cost.amount)
        elif ev.type == "session.status_idle":
            break
```

Both amounts are integer strings in cents.